anthropics/claude-code-playground, the Anthropic DevRel team's public GitHub repository, is published by hand. Entries are staged in a private source repository, which is the source of truth. For each export, a maintainer starts from a clean, up-to-date checkout of the private `main`, reviews the full diff of the export against a checkout of the public repository, and then personally commits and pushes the result.